**Worked example: reading the object returned by Create Plugin Version**

An administrator at a Claude Enterprise organization (the only kind with access to the Plugins API; Claude Console organizations and those with HIPAA readiness enabled are excluded) calls `POST /v1/organizations/plugins/{plugin_id}/versions` and receives HTTP 200 with this body:

```json
{
  "id": "pluginver_01KaZmQpRsTuVwXyZ2b4c6d8",
  "components": [
    {
      "description": "description",
      "name": "review-pr",
      "type": "skill"
    }
  ],
  "content_scan": {
    "assessment": "warn",
    "reason": "credential_exposure",
    "status": "completed"
  },
  "created_at": "2026-03-14T09:26:53.589793Z",
  "created_by": {
    "email_address": "user@example.com",
    "type": "user_actor",
    "user_id": "user_01WxYzAbCdEfGhJkMnPqRsTu"
  },
  "description": "Reviews pull requests against your team's conventions.",
  "display_name": "Code Review Helper",
  "manifest_version": "1.2.0",
  "plugin_id": "plugin_01JyHfbRkZvD1gW7oTqXc3Ne",
  "reach": "contained",
  "release_notes": "Adds a review checklist for database migrations.",
  "type": "plugin_version"
}
```

*What kind of object is this?* `type` is always `plugin_version`. The twelve top-level keys shown are the fields of a successful response.

*Which ID is which?* The `id` starting with `pluginver_` identifies the stored version. The `plugin_id` starting with `plugin_` identifies the parent Plugin.

*What went in?* `components` lists the contents of the version. Here it holds one entry, with `name` set to `review-pr`, `type` set to `skill`, and a `description`. The field is null when the contents were not enumerated.

*Was it scanned?* Yes. `content_scan` has a `status` of `completed`, an `assessment` of `warn` and a `reason` of `credential_exposure`. A version that has not been scanned has null in this field, so null says nothing about what a scan would find.

*Who uploaded it?* `created_by` answers that with an `email_address`, a `type` of `user_actor` and a `user_id` beginning with `user_`. Where the uploader was not recorded, `created_by` is null.

The body describes the stored version only. To learn which version members get, the administrator reads the Plugin back.